**A colleague told me both Asana and Atlassian have built on Claude Managed Agents. Is that accurate, and what did they make?**

Your colleague has it right. Anthropic names both companies among its examples of customers shipping agents in production with Claude Managed Agents, its suite of APIs for building and deploying production-grade agents.

According to Anthropic, Asana built AI Teammates, which pick up tasks inside projects. Atlassian put developer agents into Jira workflows. Anthropic's list of examples also includes Notion, Rakuten, and Sentry, and it describes such customers as coming from across industries.